**Where a `REPL` hook finds the code's output**

*Writing my first Claude Code hook for Code Mode. What field holds the output, and what does it look like?*

Look in `tool_response`. In the experimental Code Mode, Claude's JavaScript is run by the `REPL` tool, and a `PostToolUse` hook matching `REPL` receives fields such as `code` (the JavaScript itself), `result`, `stdout`, `stderr`, and `toolsUsed`. Here, code that ran `cat` through Bash returned the contents of `notes.txt` in `result`:

```json
{
  "code": "(await $`cat notes.txt`.text())",
  "result": "deploy token: abc123",
  "stdout": "",
  "stderr": "",
  "toolsUsed": ["Bash"]
}
```